**Static call or `new`? Reading Google Cloud setup code in PHP**

The way a client is built hints at which Google Cloud offering a PHP project uses for Claude. A `new` expression with a `workspaceId:` argument, plus `google/auth` among the project's packages as a soft dependency, points to the Anthropic managed offering and its beta class:

```php
$client = new Anthropic\GoogleCloud\Client(workspaceId: $id);
```

A static `::fromEnvironment()` call is the pattern for the Google managed offering, whose class in the Anthropic PHP SDK is `Anthropic\Vertex\Client`.